**Bringing Claude into a private channel**

Before a group can hand Claude a sensitive task in its private channel, Claude has to be a member of that channel. When it is not yet there, someone in the channel adds it with a single command, after which members can ask Claude what it can access and proceed with the work. In Claude Tag, the command to type in the private channel is:

```
/invite @Claude
```